**pytest's `::` syntax in the Browser Use Demo tests**

The `::` syntax of pytest narrows a run of the Browser Use Demo test suite, part of Anthropic's claude-quickstarts repository, to less than a whole file. A file path alone runs that one file. Appending `::` and a class name selects one test class, and a second `::` followed by a method name selects one test method.

```bash
pytest tests/test_message_renderer.py -v
pytest tests/test_message_renderer.py::TestMessageRenderer -v
pytest tests/test_message_renderer.py::TestRenderMethod::test_render_string_message -v
```